A contractor accidentally printed a secret into a shared build log, and Kwame, who administers the team's tooling, needs to know how far the damage could reach. The secret starts with `sk-ant-oat01-` and is the bearer token for a Claude Code routine, a saved prompt with repositories and connectors that runs in Claude Code on the web. The build sends it to the experimental endpoint `POST https://api.anthropic.com/v1/claude_code/routines/{routine_id}/fire` to start runs.

This token is scoped to a single routine. Someone holding it can trigger that one routine and nothing more: it grants no read access, no access to other routines, and no access to account data. Unwanted runs would still draw down Claude Code subscription usage, so Kwame should replace it. In the routine's API trigger settings at claude.ai/code/routines he can revoke the token, or generate a new one, which revokes the previous token.